The team behind a lease-review tool for property managers notices that some requests cost five times as much per token as others. Short leases are cheap. A bundle of leases and amendments pasted into one giant prompt is not. All of the calls go to Claude Haiku 5.5.

The explanation is that Claude Haiku 5.5 has two price levels, chosen by prompt size. Prices are per MTok, meaning per million tokens:

| Prompt size | Input | Output |
|---|---|---|
| 100K tokens or fewer | $0.10 | $0.50 |
| Above 100K tokens | $0.50 | $2.50 |

The large bundles cross the 100K line, so both their input and output rates are higher. When the leases can be reviewed independently, sending each in its own request with a prompt of 100K tokens or fewer keeps the work at $0.10 / $0.50.